`/one-pager`, the company strip profile command in the Investment Banking plugin of Anthropic's anthropics/financial-services repository, tells Claude to look in the skills directory for existing template skills before it builds the slide:

```bash
ls skills/ | grep -E "ppt-template|brand-guidelines"
```

If the search finds any, such as `techcorp-ppt-template` or `gs-brand-guidelines`, Claude lists them for the user and asks which one to use, or whether a clean professional format is wanted. It then loads the selected one with `skill: "[template-name]"`.